**Q: Am I right that Grasp's competitive map in Claude is something I have to ask for or choose, not what any market question triggers?**

Yes. The `competitive-mapping` skill of the Grasp plugin, listed in the Claude marketplace, is described for two situations. One is when the user explicitly asks for a competitive map of a market. The other is when the user makes a broad market request and then chooses a competitive map for it. In both cases the decision comes from the user. As for the map itself, it shows how an industry in a geography splits into archetypes, so its scope is set by an industry and a place. A question about a single named company is covered by a different skill, `company-lookup`.